Network rules from multiple @Claude identity profiles are merged into a single ordered list when those profiles apply to the same session. For each request, the first matching rule wins. An identity profile is a named, reusable policy bundle, and its rules are allow/deny entries for outbound network access matched on host, path, and port. The `config-guide` skill of the `claude-tag-troubleshoot` plugin documents this merging behavior.